**Timeline: the three completed releases of @quickdesign/cli**

@quickdesign/cli is the command-line interface for QuickDesign, built so that a person or a Claude Code agent can drive QuickDesign from a terminal. The roadmap in its README gives a check mark to three versions. It lists no dates for them, so the order below is by version number only.

**v0.1, marked complete.** The first version covered authentication, through browser OAuth with token fallbacks. It also brought two commands: `spy`, which corresponds to the Spy Brands feature for querying the competitor ad library, and `image`, for AI image generation. The Claude Code skill dates from this version too.

**v0.2, marked complete.** Four command groups arrived together:

- `video` covers Sora 2, Kling, Seedance 2.0 including reference-to-video (r2v), and UGC, plus upscaling.
- `brand` pairs a website scraper with Brand DNA, a Claude-driven extraction delivered over SSE.
- `ad-creator` handles a single ad concept or an Advantage+ batch.
- `design` offers list, get, delete and download, working directly against PostgREST.

**v0.3, marked complete.** Much of this version concerns setup and sign-in. It introduced the `init` bootstrap, which combines a doctor check, the bundled skill and login. Refresh-token handling was added, along with a Chrome PNA fix for browser OAuth and a parallel fallback in which the user pastes into the terminal. The `video` group also gained `video subtitle`, for auto-subtitles and karaoke.

Two threads run across these entries. Authentication appears first in v0.1 and is extended in v0.3. The `video` command appears first in v0.2 and receives its subtitle subcommand one version later.